**Is it safe to run the `ant` CLI against our real Claude workspace from a pull request job, or could an unmerged branch change live agents?**

It is safe with the dry-run flag:

```bash
ant apply --dry-run .
```

This prints the detailed plan, meaning the fields of each new resource and a field-by-field diff of each update, and then exits. No resource is created or changed, and the lockfile `claude-lock.json` is not written. Reviewers can read the output to see what merging would do.

Treat the result as information, not as a gate. The command exits with code 0 even when the plan is blocked, for example because someone edited a resource in the Claude Console. Someone has to read the output for `This plan cannot be applied:` and the reason that follows it.